**Q: We've run an orchestrator with specialists for a while. In the single-agent-loop-kit support-desk example, what plumbing is expected to disappear when subagents fold into the main loop?**

A: The example's plan from the 2026-10-09 audit calls this glue: routers, classifiers, planners and context passing. It lists five pieces:

- The `delegate` tool, its agent enum and its dispatch in `app/orchestrator.py`.
- The brief the router writes for each specialist, and the summary stitching in `router.md:25`.
- `run_subagent`, once nothing but diagnostics calls it.
- Per-agent tool ownership, meaning `TOOLS_BY_AGENT` and the `declared` check. Three agents each wrap `get_order`.
- Ordering rules that exist only to pass context between agents, at `router.md:17` and `shipping.md:3-4`.

`handoff_to_claims` and `ClaimsSession` stay.